**Which calendars suit the Common Room plugin**

A user who wants to supply meeting information to the partner-built Common Room plugin, from the anthropics/knowledge-work-plugins repository on GitHub, has two named choices. Google Calendar, reached via MCP, is the server included with the plugin. Someone who keeps meetings in Outlook / Microsoft 365 Calendar will find it named as the other option. Both belong to the plugin's Calendar category, which plugin files refer to with the placeholder `~~calendar`.